**Q: If I have the Brand Voice plugin and ask Claude to "write a LinkedIn post", I assume brand-voice-enforcement is the skill meant for that. Correct?**

Correct. In the Brand Voice plugin from the Claude marketplace, brand-voice-enforcement is the skill that applies brand guidelines to content creation, and "write a LinkedIn post" is one of the requests its description names. Other listed requests include "write an email", "draft a proposal" and "create a pitch deck". Building the guidelines in the first place is the job of a different skill in the plugin, guideline-generation.